**Default guidance shipped with `advisor_20260301`**

The built-in description of Claude's advisor tool (`advisor_20260301`, beta header `advisor-tool-2026-03-01`) comes with the tool and steers the executor model, the faster model doing the task, toward two moments for consulting the stronger advisor model: near the start of a complex task, and whenever it hits difficulty. For research tasks, that default is typically enough, and no additional prompting is needed.